A quality engineer at a machining plant has a scrapped batch of housings and four exports on her desk: machine sensor readings, inspection measurements, production records and the maintenance log. She wants to know what happened around the time the parts went bad, but the timestamps do not obviously agree.

The root-cause-capa skill in Anthropic's Claude for Manufacturing plugin starts here. Step 1 of its workflow aligns sensor, inspection, production and maintenance data onto one zone-aware timeline around the event, meaning a timeline where each timestamp has a known time zone. The skill describes this step as "most of the work and the highest-risk step in the skill." The risk comes from how plant systems keep time: some record plant local time, some record UTC, and some are zone-naive, carrying no zone at all.